**Questions admins ask about capabilities in Claude Enterprise custom roles**

A custom role is a set of permissions on Enterprise plans that applies to members whose role is "Custom." These answers cover individual capabilities on the role's Capabilities tab.

**If I leave Slides off, can the member still see a deck that a colleague shares?**
Yes. Slides controls creating decks with Claude Slides, and members without it can open decks shared with them. Docs works the same way: it grants creating docs with Claude Docs, while shared docs remain openable without it.

**What does Claude Meetings (beta) allow?**
Members with the capability can add Claude to their meetings to take notes, create artifacts, and delegate tasks.

**Which capability covers a call with people from outside the organization?**
Adding Claude to meetings with external guests has its own capability, named Meetings with external guests.

**What is Claude in Chrome?**
It is the browser extension through which Claude browses web pages and acts on them for the user. The role capability of the same name grants access to it.

**How does Computer use (beta) differ from the extension?**
Computer use lets Claude see the screen and work in the apps that the user allows. The capability covers Chat and Cowork unified, the experience that combines chat and Cowork, and it covers Claude Code in two places: Claude Desktop's Code tab and the terminal on a Mac.

**Is Computer use available to every organization?**
It is in beta and is reaching organizations gradually.